Two endpoints make up the legacy Usage and Cost API for Claude Console organizations. `/v1/organizations/usage_report/messages` returns usage, and `/v1/organizations/cost_report` returns cost. Both sit inside the Admin API, so each request needs Admin API credentials. This cURL request asks the usage endpoint for seven days of daily usage, authenticated with an Admin API key:

```bash
curl "https://api.anthropic.com/v1/organizations/usage_report/messages?\
starting_at=2025-01-08T00:00:00Z&\
ending_at=2025-01-15T00:00:00Z&\
bucket_width=1d" \
  -H "anthropic-version: 2026-10-21" \
  -H "x-api-key: $ANTHROPIC_ADMIN_KEY"
```